`setNextParams` is what the Java tool runner (beta) for the Claude API offers for a take-over, meaning that your code denies a tool call from the loop. The runner yields the assistant message before any tool executes. After inspecting the call, you send that assistant message and a `tool_result` for every call yourself through this method:

```java
runner.setNextParams(...)
```

Doing so stops the tool function from running. That puts Java among the SDKs where a take-over can block execution, unlike Python and C#, where the function runs anyway. Cap the number of turns when you use it.